**Adding a third CA to a Claude Enterprise MCP tunnel**

A third certificate authority (CA) won't fit on an MCP tunnel, so one of the existing two has to be revoked first. Ask the person who runs the tunnel stack which certificate is unused, because revoking one that an install depends on breaks that install's requests at once. Service returns only after the CA is replaced or an Owner adds it back. A setup run that hits this ceiling fails with status 400 and the message `maximum of 2 non-archived certificates`.